At a mapping startup, Claude runs shell commands that merge survey data into export files. The backend developer reused the four failure labels from his `code_execution_tool_result_error` handler, and one export failed with a reason that fell through to "unknown".

Bash failures in the beta Claude Messages API have five possible codes. When a `bash_code_execution_tool_result` content block reports a failure, its `content` is a `bash_code_execution_tool_result_error` object. The `error_code` is one of `invalid_tool_input`, `unavailable`, `too_many_requests`, `execution_time_exceeded` or `output_file_too_large`. The first four match the codes of `code_execution_tool_result_error`, and `output_file_too_large` is the one his list lacked. The error object for that case looks like this:

```json
{
  "type": "bash_code_execution_tool_result_error",
  "error_code": "output_file_too_large"
}
```